**Planning auth for a PHP backend that uses Claude. What are my options, and are there catches with keys?**

The Anthropic PHP SDK's authentication options include API keys and Workload Identity Federation.

One condition applies to certain keys. If yours is a personal key or a service account key that is scoped to the organization, the request has to say which workspace it is for. Set the workspace ID in the `anthropic-workspace-id` request header. Before you deploy, check two things about the key: whether it is a personal or service account key, and whether its scope is the organization. When both are true, include the header on your requests.